`evals/routing_accuracy.jsonl` is an eval file in the support-desk example of anthropics/single-agent-loop-kit. It has 8 inputs, checks only which subagent is picked first, and has no runner. The plan from the 2026-10-08 audit says to leave it as is while the router exists and not to use it to compare designs. The plan also notes that the file stops meaning anything once there is nothing to route to.